A tool that reads the Activity Feed and then opens chats, files, projects, or artifacts is using two different Compliance API permissions on its Enterprise Admin API key. The content side also includes session transcripts, organization users, group members, and user preferences (in beta), and its scope is `read:compliance_user_data`. The feed has a scope of its own, `read:compliance_activities`. Both stop working whenever the Claude Enterprise Compliance API is turned off.